A password-protected document is one example of a file whose Microsoft Purview sensitivity label Claude for Excel, PowerPoint, and Word cannot read. The ways forward depend on the situation: a "Try again" option is worth selecting when it is shown, a user on the web should move to the desktop app, and anyone else should pick another document or contact the admin. Under sensitivity label blocking, an Enterprise plan feature, the message for an unreadable label is "Can't verify this document".